**Our refusal logging wasn't in place yet when I started debugging. Does API tracing on Claude Platform carry anything useful about declined requests?**

Yes. With API tracing, a request has a span, which is its record in the trace, and that span holds two details that matter for refusals: the refusal category and the model that served the request.

The category tells you what class of refusal you're dealing with. The serving model is handy when fallback is involved, because a request can end up on a model other than the one you asked for.

Tracing sits alongside logging in your own code. It's still worth recording `stop_details.category` and `model` for each refusal, to see which prompts and models produce them.